Whenever a game studio starts a new project, an engineer clicks through settings by hand to point Claude traces at the studio's monitoring system. She would prefer a script that does the setup, checks it, and cleans up after a project ends.

The telemetry destinations API on Claude Platform serves this purpose. It is a beta API that works at the organization level. A destination is what gets added to set up OpenTelemetry API tracing, with workspaces selected for it.

The API has create, list, update, delete and test requests, covering telemetry destinations and their workspaces. Her script can create a destination, test it, list what exists, update it as projects change, and delete it at the end. Every request field is documented at `https://platform.claude.com/docs/en/api/beta/organization/telemetry_destinations.md`.